### Handling `case "allow":` for a custom tool

`"allow"` in the `evaluated_permission` field of an `agent.custom_tool_use` event tells a Claude Managed Agents client to run the tool and report the output. A single `user.custom_tool_result` event is the reply, with no `user.tool_confirmation` ahead of it. In this Python branch, `call_tool` is a function that you write:

```python
case "allow":
    client.beta.sessions.events.send(
        session.id,
        events=[
            {
                "type": "user.custom_tool_result",
                "custom_tool_use_id": event.id,
                "content": [
                    {"type": "text", "text": call_tool(event.name, event.input)}
                ],
            },
        ],
    )
```